Cache reads in a chess-coaching app suddenly shrink partway through a game review: the tools and system prompt still hit, but later turns are written again. The app replays full history, including thinking blocks, the reasoning Claude returned on earlier turns.

That pattern fits a dropped thinking block. When the Claude API drops one on a request, the messages cache changes from that block's position onward, while the tools and system caches remain intact. A drop can happen when a block is replayed to a model that can't read it, or through a history-editing-check `drop_block`.

No cache-preserving form exists for this case, unlike tool, system prompt or effort changes. What the developer can control is the input: thinking blocks that the receiving model can read, passed back unchanged, keep the prompt cache intact.